**Zoom Contact Center address book scopes**

The address book endpoints of Zoom Contact Center have five core granular OAuth scopes in the Zoom plugin's reference. Four of them act on the resource `address_book`, and the list endpoint uses `list_address_books` instead:

```
contact_center:read:address_book:admin         (get)
contact_center:read:list_address_books:admin   (list)
contact_center:write:address_book:admin        (create)
contact_center:update:address_book:admin       (update)
contact_center:delete:address_book:admin       (delete)
```